Announcements and community feedback about MCP (Model Context Protocol) integration in Claude.ai have a home on GitHub. People following that integration can use it to stay updated on technical changes, report bugs and request features, according to its README. The repository is anthropics/claude-ai-mcp, and its security policy gives announcements and community feedback as the repository's purpose when it sets out its scope.